Legal professionals gain room for strategy development and higher-level analysis when the bulk reading of research is done faster. Finding precedents that apply, drawing out the main legal principles, and condensing complicated arguments all require going through a great deal of case law, statutes, and commentary. Claude can analyze that volume of text quickly, which makes it a tool for streamlining and expediting the legal research process.